**Fyxer in the Claude Marketplace: An Overview**

Fyxer is a plugin listed in the Claude marketplace. Its listing sums up its purpose in one line: "Search your inbox, and draft replies in your voice." The plugin therefore does two kinds of work. One is looking things up in a person's own email and meeting records, and the other is writing email on that person's behalf.

On the lookup side, a user of Fyxer can put questions to Claude that range over both the inbox and meeting notes. According to the listing, such questions can surface action items, decisions and key discussions. The plugin can also pull up the summary of a meeting or its transcript.

On the writing side, the user does not have to compose the message from scratch. They describe what they want to say, and Fyxer returns a reply drafted in their voice and, in the listing's words, "ready to send."

The listing names eight tools that the plugin provides:

- search_context
- find_recordings
- search_meetings
- get_recording
- get_meeting
- get_transcript
- draft_email
- resolve_person

The marketplace page for Fyxer carries an "Add to Claude" link, which opens in a new tab.